**In-loop checks in Binder Gauntlet**

Binder Gauntlet, a guide in Anthropic's `anthropics/life-sciences` GitHub repository, takes a user from a public target structure to a shortlist of de novo miniprotein binders, with Claude Code running the design tools. Its step catalogue numbers the stages from 0 to 6. Step 5 covers the checks that the `binder-gauntlet` skill applies inside the design-and-screen loop, and these fall into two kinds with different costs.

The first kind is cheap. The skill looks at things such as sequence composition, similarity to the target and to the target's known partners, and liabilities. These checks read `designs.csv`, the merged table of candidate scores, and they run on CPU wherever Claude Code is running. They are repeated every selection round and use no GPU time.

The second kind is structural, and it does need a GPU. The skill asks for three controls: the binder folded alone, a shuffled-sequence control, and the target's natural partner as a positive reference. The catalogue counts these as more of step 3, the complex re-prediction step in which a structure predictor models sequences. Their inputs are small FASTA sequence files, and the catalogue says to batch them together instead of giving each its own run. This follows its general batching rule, which rests on the point that loading a model takes longer than scoring one more complex.

The split matters for scheduling. With a single GPU, the catalogue's advice is to run one GPU step at a time and to fill the wait with CPU work. The skill's cheap checks belong in that wait, along with reading earlier results and writing the report, whereas the batched controls take their turn on the GPU like any other prediction run.